**A browser agent fails with 400 after switching models**

A browser automation agent moves from Claude Haiku 4.5 to Claude Sonnet 5.6, and its requests begin returning 400 errors. One thing to check is the beta header list. On Claude Sonnet 5.6, `fine-grained-tool-streaming-2025-05-14` causes a 400 error when sent with a browser use or computer use toolset. Projects from Claude Sonnet 4.5 and Claude Sonnet 4 might carry the same header. Take it out, and on every user-defined tool that needs the behavior, set `eager_input_streaming: true`.